**One object for configuring a Python Agent SDK query**

Choosing tools (`tools`, `allowed_tools`, `disallowed_tools`), connecting MCP servers (`mcp_servers`, `strict_mcp_config`), setting a `system_prompt`, and controlling permissions (`permission_mode`, `permission_prompt_tool_name`, `can_use_tool`, `ask_when_auto_mode_cannot_check`) all happen in one place in the Python Agent SDK. The `hooks` and `sandbox` settings sit there too. No argument is mandatory, because every field comes with a default value. That place is the dataclass `ClaudeAgentOptions`, which configures Claude Code queries.

```python
defaults = ClaudeAgentOptions()
options = ClaudeAgentOptions(allowed_tools=["Bash"], permission_mode="acceptEdits")
```